**Labeling the two text columns**

Noor is building an internal dashboard of how a marketing agency's staff customize Claude. Each record she receives holds two pieces of text, and she needs accurate column labels and a sensible message for blanks.

In the response of the Claude Compliance API's `GET /v1/compliance/organizations/{org_uuid}/user_preferences` endpoint (beta, Enterprise organizations only), `conversation_preferences` is the member's "Instructions for Claude" text from their personal settings. `cowork_global_instructions` is their "Global instructions" text for Cowork, Claude's desktop agent.

```json
{
  "conversation_preferences": "Always answer in British English.",
  "cowork_global_instructions": "Prefer short status updates."
}
```

Both arrive with leading and trailing whitespace removed, so Noor needs no trimming step. Either field is `null` when the member hasn't set the text, has cleared it, or when the API withholds it after a domain claim or an account move. A label such as "never set" would therefore be inaccurate for some members.